**Already on Claude Opus 4.6 for image work. Anything left to try besides rewording the prompt?**

Give Claude a way to zoom. A crop tool, or an agent skill that serves the same purpose, lets Claude look closely at the regions of an image that are relevant to the task. Testing has shown consistent uplift on image evaluations when Claude has this ability, so it's an effective way to push performance further even though Claude Opus 4.5 and Claude Opus 4.6 already have better vision than previous Claude models.

You don't need to design the tool from nothing. Anthropic has created a recipe for the crop tool at https://platform.claude.com/cookbook/multimodal-crop-tool.